**The first job of session two**

Before resuming work, an agent returning to a project should check the whole thing end to end. Earlier sessions may have left regressions that reading the code won't reveal on its own but that checks run in a browser will. Verifying only once a piece of implementation is finished is not enough. This start-of-session habit is recommended for multi-session agents built on the computer use tool in the Claude API, and Anthropic's engineering article "Effective harnesses for long-running agents" treats it at length.